`context_window` is a dimension of `GET /v1/organizations/analytics/usage`, the Claude API's beta endpoint for token usage by dimension. It gives the context-window pricing tier of the usage and takes one of two values, `0-200k` or `200k-1M`. The field is null unless `context_window` is in `group_by[]`. Even in a grouped report it can be null, on rows that have no context-window tier, such as code execution.